**Vercel connector in Claude Tag**

The Vercel connector links Vercel to Claude Tag, where people address Claude as `@Claude` in a channel. Once it is connected, Claude can check Vercel deployment status and read logs. That ability applies in any channel where the Vercel connector is on, so the channels in which Claude can look up a deployment are the ones the connector reaches.